**Pinned variables in sec-default**

At `env.set`, Claude Code's built-in sec-default mod pins certain environment variables against the `user` tier, the plugins a person installs. Among them are any variable that managed settings set in `env` (its name in any case), `CLAUDE_CODE_PROCESS_WRAPPER` where managed settings name a launcher with `processWrapper`, and the variables that decide where a model request goes, what signs it and what is merged into its body. A user-tier caller that sets or unsets one is refused by name, while a built-in's write continues past the user tier. A variable that is not pinned is a person's plugin's to set.